A new Lead of a Model Context Protocol (MCP) working group, Hana, faces a design question she expects to be contentious. Her instinct is to send it straight to the project's Core Maintainers and skip the argument.

The MCP operating rules set an order instead. Working groups make binding decisions within their scope through three steps, and each is attempted before the next: lazy consensus, where silence by a deadline counts as consent; then a formal vote; then escalation to Core Maintainers. Hana begins by announcing the proposal under lazy consensus.

Interest groups work differently. They operate by rough consensus, and their output is non-binding. An interest group that has adopted the WG Member tier, the level for sustained contributors, may use the same three steps for its internal decisions.